**Zapier for Real Estate: what the plugin does**

Zapier for Real Estate is a plugin listed in the Claude marketplace on claude.com. Its intended users are real estate agents, teams and brokerages, and its subject is their leads and deals, meaning prospective clients and the transactions that follow. The listing names three products in which the plugin works those leads and deals: Follow Up Boss, kvCORE and Lofty.

The tasks described in the listing fall into three groups. The first is record keeping. The plugin can find contacts and update them, and it can add notes and tasks.

The second group concerns the response to leads. According to the listing, the plugin can text new leads within minutes, and it can rank who to call first. One of these tasks reaches a new lead by message, while the other puts an agent's phone calls in order.

The third group covers properties and contracts. The plugin can post new listings. When a deal goes under contract, it can open a Dotloop loop. Of all the tasks that the marketplace entry describes, opening the loop is the one tied to a particular stage of a deal.

Taken in order, the listed tasks run from a lead's first arrival, through the upkeep of contacts, notes and tasks, to the point where a deal is under contract and a loop is opened in Dotloop.